**Q: I'm a longtime Vim user, and I'd assumed that Claude Code only got Vim keys after it became generally available. True?**

Vim support came earlier than that. Claude Code 0.2.34 added Vim bindings for text input, which users enabled with either the /vim command or the /config command. General availability arrived later, with version 1.0.0.

Two other releases before 1.0.0 also added Vim-related keys. Version 0.2.61 let users navigate menus with vim-style keys (j/k) or bash/emacs shortcuts (Ctrl+n/p), and version 0.2.105 added word movement keybindings for Vim.